MCP tunnels, which connect Claude to MCP servers inside a private network, are managed by organization admins in the Claude Console. The Console lists MCP tunnels under Manage, and a tunnel's page shows its domain. Because the feature launched on May 19, 2026 as a research preview, an organization needs to request access to it.